**Same tool, different deadline**

Two calls to one custom tool can need different handling in a Claude Messages API request that combines async tools with programmatic tool calling. One may be marked as running and finished later. The other must get a final result in roughly 4 minutes, the time that Claude's code waits, and can't be async at all. To tell them apart, inspect the `tool_use` block: the second kind has a `caller` field that names code execution.